**We already run a key management service in-house for other systems. Can Claude data be encrypted with a key from it, and does that force a storage choice?**

What you're describing is a customer-managed key: a key that your organization holds in its own key management service and uses to encrypt its data. Claude Platform offers it under both storage arrangements, so it doesn't decide where the data lives.

With Enterprise Frontier Safeguards (EFS, in beta), data goes to a bucket in your cloud account, and using your own key is the recommended choice, with an Anthropic-managed key as the alternative. With Anthropic-managed storage, the customer-managed key is one of the Enterprise Data Controls options. Under EFS, your team can't read Sealed Safety Data (the encrypted prompts, responses and model reasoning), even in your own bucket.